Scheduled tasks in Claude Desktop 3.6556.1 or later pause when two conditions hold: the bootstrap server (the HTTPS endpoint that returns each user's configuration) is unreachable at launch, and the device's own configuration sets no complete connection to the inference provider. The tasks don't run until the app gets its configuration from the server. After that, each task that missed a run runs once.